Three people want the same quarterly update from a facilities manager, each in a different form. His director edits in PowerPoint, a colleague works in Google Slides, and the building's tenants just need a PDF to read. Before choosing a tool to make the slides, he checks which formats it can produce.

SlidesGPT, a plugin that can be added to Claude to generate presentations with AI, names all three. Its listing in the Claude marketplace gives this among the available features: "export and download as PowerPoint, Google Slides, PDF, and more." The words "and more" point to further options, but only those three are named.

Going by the listing, he would name his topic, let SlidesGPT generate the slides, and then export and download the presentation in the format each reader asked for.